**Troubleshooting: unassigned cost in a report with chat and session tags**

*Applies to:* Usage and Cost Analytics API reports grouped by `tags.claude_apps[cost_code]`, in beta for eligible Claude Enterprise organizations. `cost_code` is an example tag key. Chat and session tags are the labels that members add to chats and sessions outside claude.ai projects.

**Members can't tag their chats or sessions.** Check the tag's **Chats and sessions** setting on the claude.ai tags page (claude.ai/admin-settings/tags). An owner has to set it to **Optional** or **Required** so that members can add the tag to work that isn't in a project.

**You can see cost with no value but not whose it is.** Finding people whose usage belongs to no department is one of the purposes of this report. Replace the tag grouping with `actor`, then add a `claude_apps` filter whose value is empty. In a URL, the filter is:

```
tags[claude_apps][cost_code][]=
```

**A member tags everything and still has cost with no value.** This is expected. Some cost carries no tag value however consistently the member tags, so an appearance in the `actor` results doesn't prove that someone skipped tagging.

**Retagging a chat didn't change earlier totals.** Usage retains the value it had. Editing the tag later, or moving the chat or session into or out of a project, leaves earlier usage where it was. The exception concerns some older usage after a move.

**A value starts with `anthropic:unknown`.** That value isn't one that the tag defines, so don't treat it as a cost code.